AWS managed policies are ready-made IAM (Identity and Access Management) policies, and five of them exist for Claude Platform on AWS, the Anthropic-operated Claude service reached through an AWS account. They cover common access patterns, which lets a team use one in place of a custom policy. The set consists of `AnthropicFullAccess`, `AnthropicReadOnlyAccess`, `AnthropicInferenceAccess`, `AnthropicLimitedAccess`, and `AnthropicSelfHostedEnvironmentAccess`. Custom policies remain possible through standard IAM syntax, with actions in the `aws-external-anthropic` namespace such as `aws-external-anthropic:CreateInference`.